An elevator-servicing firm's dispatcher tool runs a follow-up script right after installing Claude's link to its MCP server. The developer added a `sleep` and a Job-cleanup line, guessing that credentials might not be ready and that leftovers might remain.

Neither line is needed after a successful programmatic-access install of MCP tunnels on Claude Platform (research preview). The Anthropic Helm chart runs its setup component, which fetches the tunnel token and registers a CA, as a pre-install hook Job. As a result this command blocks until that Job completes:

```bash
helm install mcp-tunnel \
  oci://us-docker.pkg.dev/anthropic-public-registry/charts/mcp-tunnel \
  --version 2.1.0 \
  --namespace mcp-tunnel --create-namespace \
  -f values.yaml
```

Helm removes the Job by itself when it succeeds. If the command instead fails with a hook error, the MCP tunnels troubleshooting topic on setup component authentication failures is the place to look.